The `uprof_` ID of a user profile tells Claude Platform which end customer a request belongs to, but on Amazon Bedrock and Vertex AI a wrong value can pass unnoticed. On these two platforms, a successful response doesn't confirm that the ID sent matches a profile. The dependable value is the one returned by `POST /v1/user_profiles` when the customer was registered and stored on your customer record. Registration takes place in a Claude API organization or one on Claude Platform on AWS, since Bedrock and Vertex AI don't have those endpoints.